A developer of a podcast transcription service routes all Claude API traffic through a shared client that sets the request headers. She wants Claude to keep chatting while a transcription job runs for minutes, and she expects that she'll have to add an opt-in header to that client first.

The feature that she needs is async tools on the Messages API, and async tools need no beta header of their own. Her changes go in the request body. She declares the wait tool, `{ "type": "wait_20261101", "name": "wait" }`, in `tools`. When Claude calls the transcription tool, her application answers right away with a `tool_result` block whose `status` is `"running"`. Once the transcript exists, it sends another `tool_result` block for the same call. The transcription tool's own definition stays as it is.